# Decision guide: how often should Claude Desktop ask users for something?

Several Claude Desktop managed settings control the prompts and clicks that users meet around connectors and tools. The choices below reflect v20.3155.1 (2026-12-24) and v20.10192.0 (2026-12-29).

**Should read-only connector tools run without a prompt?** Since v20.3155.1, read-only tools of known connectors run without asking in chats and tasks. To bring the prompt back for a given server's tools, set them to `ask` in that server's `toolPolicy`. Setting `mcpPersistentAlwaysAllowEnabled` to `false` also makes Claude ask before it uses these read-only tools.

**Should users be offered "Skip all approvals" mode?** The boolean `skipApprovalsEnabled`, added in v20.3155.1, allows it:

```json
{
  "workspace": {
    "skipApprovalsEnabled": true
  }
}
```

Version 20.10192.0 extended the setting, in tasks, to Claude in Chrome. Questions about websites there remain, unless `autoModeEnabled` is `true` and the model supports Auto mode.

**Should users have to press Connect for a remote MCP server?** If not, v20.10192.0 gave remote `managedMcpServers` entries two options: `oauth.autoConnect` for Windows, and `oauth.enterpriseManaged`, which relies on your identity provider. An entry missing what these options need isn't loaded.

**Should Claude send files to Google services?** In v20.10192.0, `mcpFileUploadsEnabled` set to `true` came to also cover attaching files to Gmail messages and saving files to Google Drive. An organization that had already turned it on gained both abilities with that release.